**`rejected the credential from its headersHelper` in Claude Code**

```text
MCP server "<name>" rejected the credential from its headersHelper (check the helper and run /mcp to reconnect, or to authenticate if the server also uses OAuth)
```

This message concerns a remote MCP server configured with a `headersHelper` script, the helper that returns the server's credential. By the time it appears, Claude Code has already re-run the helper and retried the tool call once. Check that the helper returns a credential the server accepts, then reconnect from `/mcp`. Reconnecting runs the helper again.